Interactive `org:admin` tokens, issued through the `ant` CLI for calls to the Claude Admin API, are short-lived. When requests begin returning 401, refresh the token by repeating the export:

```bash
export ANTHROPIC_AUTH_TOKEN=$(ant auth print-credentials \
  --profile admin --access-token)
```

Should the 401 responses continue, rerun whichever `ant auth login` command you originally signed in with, and follow it with the `export` command again.